After attaching a Jira server through Claude's beta MCP connector, a developer may want `claude-sonnet-4-6` to reach for its tools more eagerly or more sparingly. The `mcp_toolset` entry configures which tools of the Model Context Protocol (MCP) server are enabled in the Messages API request. How readily the model calls those tools is steered somewhere else, in the system prompt.